**`memoryStores.list` lists stores, not their contents**

`memoryStores.list` authorizes exactly one route on Claude Models on Google Cloud (Anthropic managed): `GET /v1/memory_stores`. It does not extend to the listings inside a store. Both `GET /v1/memory_stores/{memory_store_id}/memories` and `GET /v1/memory_stores/{memory_store_id}/memory_versions` check `memoryStores.get` instead. Admin, User and Viewer, the three predefined IAM roles, each include the two permissions. A caller with `roles/claude.viewer` can therefore enumerate stores and then read their memories and version history.